# Worked example: four actions with the Claude API computer toolset

This example follows a short sequence of calls to members of the computer toolset, as defined in the Claude API beta Messages reference. Each call is a `tool_use` block, and the steps below show the `input` where it carries values.

**Step 1: scroll down.** The `scroll` tool, with input type `BetaComputerScrollInput`, scrolls at a given (x, y) pixel coordinate. When `coordinate` is left out, it scrolls at the current cursor position. Its description also carries an instruction: "Do NOT use PageUp/PageDown to scroll."

```json
{ "scroll_direction": "down", "scroll_amount": 3, "coordinate": [640, 400] }
```

Here `scroll_amount` counts clicks of the scroll wheel.

**Step 2: triple-click.** The `triple_click` tool takes a `BetaComputerTripleClickInput` and triple-clicks the left mouse button. It follows the same positional rule as scrolling: the click lands on the specified (x, y) pixel coordinate, or wherever the cursor currently is if no `coordinate` is given.

**Step 3: enter text.** The `type` tool types a string on the keyboard. Its input, `BetaComputerTypeInput`, holds that string in the `text` field.

```json
{ "text": "Quarterly summary" }
```

**Step 4: pause.** The `wait` tool waits for the time given in `duration`, a number of seconds in `BetaComputerWaitInput`. The largest permitted value is 300.

```json
{ "duration": 2 }
```

A `duration` of 400 would exceed that maximum, since a single `wait` call covers at most five minutes.